Consider a developer who has agreed to the contributor terms of Anthropic's claude-code-playground GitHub repository. Months later he learns that his employer holds rights over work he believed he was free to submit. He wants to know whether he has to say anything.

He does. Section 8, Notification, of the Individual Contributor License Agreement v2.2 reads: "You agree to notify the Company of any facts or circumstances of which you become aware that would make these representations inaccurate in any respect." The Company is Anthropic, PBC.

The representations are the statements a contributor makes in the agreement. Section 4 has him represent that he is legally entitled to grant the license, and section 5 that each Contribution is his original creation. Because the wording covers inaccuracy "in any respect," he notifies Anthropic, PBC once he becomes aware of a fact that undercuts one of those statements.